`daily-production-report` is a skill in the claude-for-manufacturing plugin that reads the consolidated dataset as its primary input and reads the plan, output and downtime exports alongside it. The dataset's contract treats it as a different case from the other two skills that open raw exports, and says the extra reading is not a second opinion. The dataset supplies the freshness picture and the classified mismatches, while the exports supply rows at their native grain.